An estimator at a plant that runs Infor M3 hopes to draw past quotes and costing figures straight from the ERP. First she wants proof that the connection works and points at her own facility.

The `onboarding` skill of the Claude for Manufacturing plugin tests an Infor M3 connector with this call:

```
MNS150MI_GetUserData_CurrentUser
```

Claude is to read back the company, division, facility and warehouse that it returns, along with the calls listed in the plugin's `shared/erp-connectors.md` that answer. This is a reachability and shape check that pulls no business data.

Her larger hope meets a limit. The plugin cannot get standard cost or quote history from M3. The skill has Claude name those two kinds of data once, at this point in the Systems step, so she learns of the limit during setup.